**What is the Sent connector in the Claude marketplace?**

Sent is a connector listed in the Claude marketplace on claude.com. Once it is connected, Claude can send and manage customer messages on three channels: SMS, WhatsApp and RCS. The listing presents it as a way to build and manage production messaging agents and workflows. The uses it names are messaging agents, notifications, reminders, alerts and one-time passcodes (OTP). Beyond sending, the listed features cover message templates, contacts, SMS compliance checks, Sender Profiles, phone number lookup, analytics and account details.